Finding the root cause of a problem in a production session can be left to an agent, with the human reviewing the answer rather than the replay. The agent gets there by going to the relevant moment, looking at screenshots and accessibility trees, comparing DOM state, and reading console and network activity. It ends by filing a fix or passing along what it found. This workflow is the one that Subtext's Claude marketplace listing describes for an agent that has been given a Subtext link.